Skipping the account-level switch is an easy mistake when federating AWS workloads into the Claude API through STS, since the switch is off by default. The remedy is to open **IAM** in the AWS console, select **Account settings**, and enable **Outbound web identity federation**. In Python with boto3, the equivalent is:

```python
import boto3
boto3.client('iam').enable_outbound_web_identity_federation()
```

Until the flag is on, `GetWebIdentityToken` calls fail with `OutboundWebIdentityFederationDisabledException`.